**Our team is split between React on one product and plain jQuery on an older one. Am I right that the Dx Devextreme plugin handles both?**

You are right. The skills in Dx Devextreme, the Claude marketplace plugin made by DevExpress, cover five targets: Angular, React, Vue, jQuery and ASP.NET Core Controls. React and jQuery are both on that list, so the same plugin applies to each of your products. Individual skills repeat the same range. The devextreme-button skill, for instance, helps with the DevExtreme Button component (dxButton) in all five, and the devextreme-datagrid skill does the same for the DataGrid component (dxDataGrid).